Suppose a user types "Extract the text from this PDF and summarize it" to an agent running `claude-sonnet-5-5` or another model that supports Agent Skills. Until that moment, the agent's system prompt has held one entry about PDFs: the name `pdf-processing` and a description of when it applies. The full instructions arrive only after Claude runs `bash: cat pdf-processing/SKILL.md`, and they then guide the rest of the task. This staged delivery is the progressive loading of Agent Skills. The Skill here is a custom one and should not be confused with the pre-built `pdf` Skill.